Checking an inventory export against written instructions needs an agent that handles structured records as well as prose. A Claude Managed Agents (beta) agent works with both once they are mounted in its sandbox. The export can be `.csv`, `.json`, `.xml` or `.yaml`, the formats grouped as data files. The instructions can be plain text in `.txt` or Markdown in `.md`, which are the formats grouped as documents.